"Submitted" has a specific meaning in the Claude for Legal Individual Contributor License Agreement v2.2: any form of electronic, verbal, or written communication sent to Anthropic, PBC or its representatives. It includes, but is not limited to, communication on electronic mailing lists, source code control systems, and issue tracking systems managed by or on behalf of Anthropic for discussing and improving the Work, meaning the products Anthropic owns or manages. Excluded is communication that the Contributor conspicuously marks or otherwise designates in writing as "Not a Contribution."